End-of-prompt queries are a long context prompting technique on Claude Platform, used when a prompt carries 20k+ tokens of documents or data. The developer writes the documents first and the question last. In tests, this placement improved response quality by up to 30 percent, and the benefit showed especially with complex inputs made of multiple documents. The figure is an upper bound from testing, so a given prompt may gain less. Putting long material above the query helps across all Claude models.